**Q: We call Claude through Amazon Bedrock rather than Anthropic directly. Do the rules about not modifying context around thinking blocks skip us?**

They don't. Preserved thinking, the Messages API check that returns an error when the system prompt, tools, or messages before one of Claude's encrypted thinking blocks have been modified, covers four kinds of account: Claude Platform organizations, Amazon Bedrock accounts, Google Cloud Vertex AI projects, and Microsoft Foundry projects.

Whether your Bedrock account is affected depends on the model and the account's age. Claude Fable 5.2 and Claude Mythos 5.2 enforce it for all accounts. Claude Fable 5.1, Claude Opus 5.5, Claude Sonnet 5.5, and Claude Haiku 5.5 enforce it for accounts created on or after August 31, 2026 (00:00 UTC).